**Q: A teammate told me Qt is the preferred UI toolkit for a Zoom Video SDK desktop app on Linux, with GTK as a workable alternative. Is that right?**

A: Yes, that matches the guidance in the video-sdk/linux skill of the partner-built Zoom plugin for Claude, in the anthropics/knowledge-work-plugins repository. The skill marks Qt integration as recommended on Linux and GTK integration as supported. Those two are part of a longer list: for UI integration on Linux, the skill names Qt, GTK, SDL2 and OpenGL. The Windows/Mac side of its comparison uses different frameworks, namely Win32, WinForms, WPF and Cocoa.